A recipe app rewrites ingredient lists for different diets using Claude Models on Google Cloud (Google managed). Its developer wants to build evals from real traffic and currently saves a few sample requests by hand each week.

OpenTelemetry tracing supports that goal, since building evals from real traffic is one of its uses. OpenTelemetry is a vendor-neutral standard that most observability platforms support, and it records each request as a trace made of steps called spans. On Claude Models on Google Cloud (Google managed), tracing is available for the Messages API on all models, which covers the recipe rewrites whichever model she picks.

The coverage listed for this platform stops at the Messages API. Managed Agents is not listed as supported for tracing on the Google managed offering, so she should not plan on session traces there.